# Troubleshooting: a personal Claude account did not migrate into the organization

**Symptom.** The Compliance API feed (`GET /v1/compliance/activities`) shows an `account_migration_failed` activity, meaning that a member's personal Claude account did not finish migrating into the organization.

**Where to look.** Read the optional `failure_reasons` array, which names each reason once. In these values "source" is the member's personal account and "target" is the organization.

**The personal account is the obstacle**

- `source_equals_target`, `source_not_personal_org`, `user_not_member_of_source`, `user_not_sole_member_of_source`: all four say the account is not a single-member personal account that can be migrated.
- `source_too_large`: the account holds more data than a migration can move.

**The organization is the obstacle**

- `target_not_enterprise_org`: the organization's plan does not accept the migration.
- `target_membership_not_provisioned`, `target_membership_unassigned_no_seats`: the member has no usable seat in the organization.
- `target_became_inactive`: the organization became inactive before the migration finished.

**Another migration is involved**

- `already_member_of_target`: the migration already happened.
- `already_migrating`: a different migration of the same account is in progress.

**The migration was stopped**

- `migration_failed`: an error stopped it.
- `anthropic_staff_action`: Anthropic staff stopped it.

**The reason is withheld.** `migration_blocked_redacted` replaces every reason that is not shared with the organization, so the value does not reveal which cause applied.

**The value is not listed above.** New values may be added over time. Handle any unrecognized value as a generic failure. The value `"unspecified"` is part of the enumeration but is never emitted.